Firmware for a line of smart thermostats gets a nightly bug hunt from Claude. The embedded team plans to drop whichever model it picks to a cheap setting, assuming the quality loss will be similar either way. That setting is the Claude API's effort parameter, which governs how much thinking, tool calling, and self-verification the model does.

Anthropic's internal defect-search benchmark, with 10 runs per setting, shows that the loss depends heavily on the model. Claude Opus 5.5 at `low` cost about a fifth of what it cost at `medium`, but it scored 34 points lower. Claude Fable 5.2 at `low` cost 37% less than at `high` and scored 4.3 points lower.

The team should sweep effort for each candidate on its own firmware, one session per level. Claude Fable 5.2 has data retention requirements, which should be checked before trying it.